# Questions and answers about storefront-mcp-server

These answers cover storefront-mcp-server, the MCP server behind the hosted shopping agent in the `anthropics/commerce-agents` repository.

**Which tools should be in the list?**
Thirteen: `search_products`, `get_product_details`, `get_cart`, `add_to_cart`, `update_cart_item`, `remove_from_cart`, `get_preferences`, `save_memory`, `recall_memories`, `get_orders`, `get_order_status`, `search_policies` and `get_fulfillment_options`.

**Why are there no presentation tools?**
They are custom tools in the agent's manifest, and the host application executes them. This server therefore serves none.

**Where is `load_skill`?**
It does not exist here. The Managed Agents platform loads skills itself.

**Which tools touch memory?**
`save_memory` writes, with validation and filtering applied. `recall_memories` is a read. `get_preferences` is also a read, and its result is the profile plus injected memory facts.

**How is the server started, and where does it listen?**

```bash
python shopping-agent/managed-agents/storefront-mcp-server/storefront_mcp_server.py   # 127.0.0.1:8200/mcp
```

**What can be configured through the environment?**
Five variables are read for ordinary settings: `STOREFRONT_MCP_HOST`, `STOREFRONT_MCP_PORT`, `STOREFRONT_MCP_USER_ID`, `STOREFRONT_MCP_SESSION_ID` and `STOREFRONT_MCP_MEMORY_FILE`.

**Why does a development tunnel get HTTP 421?**
That status comes from the server's DNS-rebinding check. The HTTPS tunnel used in development has to terminate on loopback and rewrite the `Host` header to `127.0.0.1:<port>`; otherwise the check answers 421.